**Q: We're rolling out Claude Desktop on 3P. What decides whether a new scheduled task asks for permission or runs in Auto?**

In Claude Desktop on third-party (3P) 19.56994.0 or later, the `autoModeEnabled` configuration key decides the permission mode in which a new scheduled task in the Claude tab starts. A scheduled task is a saved prompt that runs on a schedule.

When the key is `true`, the task starts in **Auto**, whether Claude creates it or the user creates it on the **Scheduled** page. The exception is a task that Claude creates in a project chat's thread, which starts in **Manual**.

When the key is `false` or unset, the task starts in **Manual**. **Auto** also needs a model that supports it.